**History of the Ruby keyword `compaction_control:`**

`compaction_control:` told the Claude Ruby SDK's tool runner to compact a conversation on the client, using an extra request to summarize it. Its retirement came in two stages. In v1.74.0 it stopped working, and passing it raised an `ArgumentError`. In the Ruby SDK version that uses API version `2026-10-21`, the option is gone from `client.beta.messages.tool_runner` entirely. Server-side compaction, where the API writes the summary, fills its role.